**After I compact with the Claude API, can I tidy up the recent turns I held back, maybe drop one or repeat an important older message?**

Not if you want the thinking in those turns to survive. On models with preserved thinking, such as claude-sonnet-5-6, the turns kept after the compaction block must come directly after the summarized messages and go out exactly as they appear in your history. In practice, for compaction (beta, `compact-2026-09-04`):

- Don't edit a kept message.
- Don't send a message again once it has been summarized.
- Leave no gap: no message may be skipped between the last summarized one and the first kept one.
- Insert nothing at that boundary either.

Break one of these and the API still accepts the compaction block, but the kept thinking fails on the first later request that sends it.